**Q: We built our agent in the Console months ago. If I write a file with the same name and config, `ant apply` will match it up and take over managing it, right?**

It won't. The Anthropic CLI's `ant apply` cannot adopt a Claude Managed Agents resource that was created any other way. That covers the Console, `ant beta:agents create` and the SDKs. A file describing such a resource creates a second one, and that new copy is what gets recorded in `claude-lock.json`, the file where `ant apply` keeps the IDs of what it manages.

You can still use the existing agent from your managed files. Reference it by its ID (`agent_01...`) instead of by path, for example in a deployment's `agent` field. It remains unmanaged, and you keep track of that ID yourself.